A greeting-card generator built on Claude Opus 4.6 turns up randomness for funnier verses and sets a fixed token allowance for reasoning. Its sibling, a limerick bot on Claude Opus 4.1, also writes the first words of the reply itself so the model continues from them. Both are headed for Claude Opus 5.6.

Claude Opus 5.6 rejects thinking budgets and sampling parameters, which matters when migrating from Claude Opus 4.6, 4.5 or 4.1. Both apps must drop the budget and omit `temperature`, `top_p` and `top_k`. They can omit `thinking` or set its type to `"adaptive"`, and lower the effort level for less thinking.

The limerick bot has a further edit. Claude Opus 5.6 rejects prefill, a change for code coming from Claude Opus 4.5 or 4.1, so `messages` must not end with a prefilled assistant turn. Leaving any of these in a Messages API request can return a 400 error.